**Q: I'm new to this. Does my Rust MCP client need the server already running, or does it launch it? And how does the server know what my client is called?**

The Rust client in the Model Context Protocol (MCP) "Build an MCP client" tutorial, version 2026-07-28, launches the server itself. Its `connect_to_server` method on `MCPClient` treats the first server argument from the command line as the command and passes the rest as that command's arguments. It then spawns the server as a child process.

The client's name, `mcp-client-rust`, comes from a `ClientConfig`. Without one, the client would report the crate name and version of rmcp, the Rust MCP library it is built on.

```rust
let mut command = Command::new(&server_args[0]);
command.args(&server_args[1..]);
let process = TokioChildProcess::new(command)?;

let config = ClientConfig::new(
    ClientCapabilities::default(),
    Implementation::new("mcp-client-rust", "1.0.0"),
);
```

Calling `connect_to_server` while a session already exists fails with "Client is already connected to a server".